A marketing manager jots topic ideas throughout the day and wishes something would turn them into drafts without being asked. He wonders whether Copy.ai, the go-to-market AI platform, is heading that way. In Anthropic's case study, Copy.ai Chief Marketing Officer Kyle Coleman described it as a future goal: "I envision a day where a marketer could make a note in Copy.ai, and then an AI assistant could ask, 'Would you like me to draft content for these topics?'" Coleman expected more efficiencies and creative possibilities for marketers once that level was reached. This was a vision, not a feature available at the time. The case study also said Claude would continue to serve as the foundation of Copy.ai's AI capabilities as the company hoped to integrate advanced features into its platform.